Anthropic's 2026 Agentic Coding Trends Report identifies eight trends that it expects to define agentic coding in 2026, and it says all eight converge on a single theme. In the report's view, software development is changing from work centered on writing code into work grounded in orchestrating agents that write code. The report attaches a condition to that shift: the human judgment, oversight and collaboration that ensure quality outcomes are maintained as the change happens.